A team that already relies on certain tools and keeps its information in certain data sources may want Claude connected to them. The Claude feature built for that purpose is called connectors. When someone asks how to hook Claude up to the software their colleagues work in every day, or to a data source their group depends on, connectors are the feature to look at, and Connectors is the name of the Claude Help Center collection to search for.